**Phone notifications in Claude Cowork**

Claude Cowork sends a notification to the user's phone in two situations: when Claude finishes a task, and when Claude needs the user's input. With Cowork in the cloud, where sessions follow the Claude account, the user can then open the same session from another surface to answer Claude's question or pick up the finished output.